A backend developer has to make sure that a ratio shown to clients is calculated correctly, not produced by a model's guesswork. The startup Kepler handled this with three pieces, according to Anthropic's April 30, 2026 article. First, it built deterministic execution environments that Claude can invoke for every operation that needs to be provably correct, such as computing a ratio or resolving a fiscal period. Second, it developed a proprietary ontology, a map from financial concepts to precise definitions and formulas, which can be customized on a per-use basis. Third, it enforces security and access control restrictions at every step, governing which data sources each user can pull from. The design reflects Kepler's view that in finance the model is one stage in a pipeline rather than the whole system.